**I edited history on purpose through the probe self-test and Claude didn't complain. I'm sure the model supports preserved thinking. What else could be off?**

When the edited replay drops nothing, `drop_block_probe.py` reports `NOT WIRED`. Work through these causes:

- The model id is wrong; recheck it, since the check applies only to models with preserved thinking, such as Claude Fable 5.2 or Claude Haiku 5.5.
- The platform doesn't have the controls.
- The beta header is missing (the value is `thinking-binding-controls-2026-08-01`).
- The field is misspelled.
- A gateway or proxy between you and the API drops the `anthropic-beta` header or the `block_binding` field.

To expose that last cause, run the self-test along the route that production requests take.